**How unmerged commits get lost when a worktree name is reused**

Commits that were never pushed or merged can disappear from a Claude Code worktree branch through one sequence of steps. First you remove the worktree (a separate checkout with its own branch) using `git worktree remove`, and afterward you start `claude --worktree` with the old name. Claude Code then overwrites the branch `worktree-<name>` with no check for unmerged work; for the name `feature-auth`, that branch is `worktree-feature-auth`. Pushing or merging first keeps the work safe. If the damage is done, Claude can look for the missing commits when you ask it to run `git fsck --no-reflogs`.